**I figured I could dodge the queue cap in Claude's Message Batches API by packing everything into a few giant batches. Good trick?**

It won't help, because the processing queue limit doesn't count batches. It counts batch requests, which are the individual parts inside a Message Batch. One batch of 30,000 requests and thirty batches of 1,000 requests each both use 30,000 places in the queue. A place is held until the model has successfully processed that batch request, so submitting the batch doesn't release anything. To judge your headroom, add up the unprocessed batch requests across all your batches and all models, then compare the total with your tier's cap: 200,000 on Start, 300,000 on Build, or 500,000 on Scale.